**Is there a Claude plugin for running a Facebook Page's regular posts, and what does it cover?**

Yes. The Claude marketplace lists a plugin called Facebook Posts Skills - Automations.app. It bundles 12 Agent Skills, all aimed at organic Facebook Page posts. According to its listing, the skills cover editorial briefs, captions, calendars, link previews, accessible visuals, approval packets, post inventory, insights, format reviews, comment drafts, experiments and weekly reports. That range runs from planning a post, through writing it and handing it off for approval, to reviewing how posts performed. Named skills in the bundle include facebook-post-editorial-brief, facebook-post-copy-variants, facebook-post-content-calendar and facebook-post-approval-packet.